One mistake to check for when reviewing transcript-archiving code is a storage call placed above the response. The affected feature is Inference hooks, available only to Claude Enterprise organizations, where Anthropic waits for a verdict from your AI security server on each governed request. If the server writes the incoming frame to storage before it replies, the user waits on that write, even though an archive's verdict never varies. Swap the two steps so that `{"action": "allow"}` is returned first and the frame is persisted second, which keeps the round trip out of the user's critical path.